Chunk is an autonomous agent that CircleCI built on Claude. It resolves maintenance issues in CI/CD (continuous integration and deployment) and validates its own fixes before a human ever sees them. According to Anthropic Deputy CISO Jason Clinton's July 21, 2026 article on securing Anthropic's AI-native software development lifecycle, the approach doubled the rate at which agent tasks convert into completed pull requests.